Opening a pull request from a Claude Managed Agents (beta) session takes more than mounting the repo. A mount through a `github_repository` resource covers the files and git operations such as commits and pushes, and it stops there. The missing piece for PR generation is GitHub MCP server access, which the agent must have in addition to the mounted repository.